`choices[].index` and `choices[].finish_reason` are fully supported in responses from the Claude API's OpenAI SDK compatibility layer, and they belong to the only entry the array ever has: `choices[]` always has a length of 1. With a Python OpenAI SDK `client` pointed at the Claude API, position 0 is the one to read.

```python
response = client.chat.completions.create(
    model="claude-opus-5-6",
    messages=[{"role": "user", "content": "Who are you?"}],
)
print(response.choices[0].finish_reason)
```

On the request side, `n` must be exactly 1, and other values return a 400 error.